`bigid-shadowai-and-ai-risk` is a triage skill in the BigID plugin for Claude. It handles BigID DSPM security cases, limited to those about AI risk and Shadow AI. According to the plugin's marketplace listing, that scope includes credentials or regulated data sitting inside AI/LLM platforms, vector stores, model packages and training datasets.